**Transient and permanent schema failures**

A request to Claude Opus 5.6 or Claude Sonnet 5.6 with Claude API structured outputs can end without output that matches the JSON schema. Whether to send it again depends on why it failed.

The failure must first be recognized. It normally appears as `stop_reason: "schema_enforcement_failed"` on a 200. Amazon Bedrock reports it as a 400 instead, or as an `error` event on a stream. On a message thread, a stream that has already sent part of the tool call also ends with that event. A 400 invites the conclusion that the request was malformed, but here the request is valid. The output is discarded and the case is treated like the stop reason.

Some failures are transient, and sending the request again can succeed. A resend has two conditions attached: server tools can run again, and on a message thread the request goes out as a new thread.

A second failure points to the request's design. The first check is whether the prompt and the schema ask for the same keys and values. A prompt that asks for a rating from one to five stars, paired with a schema whose `enum` lists only `"good"` and `"bad"`, asks for two different things.

Other failures come from the input. If the text lacks a value that the schema requires, or describes a case that the schema can't express, resending rarely helps. Such a request is better logged or passed to a person. The preventive measure is a schema that gives every reply a place, with `null` allowed wherever the prompt allows a missing value.